**What IDs go in the URL for Update Session Resource?**

*Is the resource ID alone enough?*

No. The Claude API's Update Session Resource endpoint, part of the Managed Agents beta, needs two path parameters, and both are strings. `session_id` identifies the agent session, and `resource_id` identifies the resource within that session. They fill the path `POST /v1/sessions/{session_id}/resources/{resource_id}`. In a shell, the full URL looks like this:

```
https://api.anthropic.com/v1/sessions/$SESSION_ID/resources/$RESOURCE_ID
```

A resource ID looks like `sesrsc_011CZkZCKr6eXym1gWMPdQiu`, the `id` value in an example response for a GitHub repository resource. The new token you are setting does not go in the path; it goes in the JSON body as `authorization_token`.